One server in the back office of an architecture studio runs a few containers that should let Claude read the drawing register. They were started an hour ago and still no connection has been made.

For an MCP tunnel in Claude Enterprise installed with Docker Compose, the tunnel client has a `doctor` command that runs a set of checks. From the install's deployment directory, the developer runs it and fixes the check that fails:

```bash
docker compose exec tunnel-client /tunnel-client doctor --config /etc/tunnel-client/config.yaml
```

If the container isn't running, the developer reads its log and looks up the message among the tunnel client errors:

```bash
docker compose logs tunnel-client
```

The config path here is `/etc/tunnel-client/config.yaml`, which differs from the one used on Helm. With a research preview tunnel, these steps apply only on release 3.0.0 or later.